One helper function prepares every follow-up request in a minor-league baseball club's back-office app. Some conversations crunch ticket numbers with code alone, while others build sponsor slide decks, and the helper puts the saved workspace id in the same spot for both.

That workspace is the container on the Claude API, and in the Anthropic Go SDK the id's place depends on whether Agent Skills are loaded. A deck conversation uses the `pptx` skill, so the id goes in `ID` on the `OfContainers` value, beside the same `Skills` as before. A conversation without skills passes the id through `OfString`.

```go
var c anthropic.MessageCreateParamsContainerUnion
if len(skills) > 0 {
    c.OfContainers = &anthropic.ContainerParams{Skills: skills, ID: anthropic.String(id)}
} else {
    c.OfString = anthropic.String(id)
}
```

The result is assigned to `Container` on `anthropic.MessageNewParams`. Both variants are non-beta.